Ahmed is building a Model Context Protocol (MCP) server whose video-render tool runs for a long time, and he has been sketching a homemade job queue with a separate polling tool. MCP tasks fit here: a server can answer a long-running `tools/call` with a task, and the MCP tasks extension defines the messages to send.

On a protocol revision 2026-07-28 connection, every request from Claude Code carries its client capabilities at:

```
params._meta["io.modelcontextprotocol/clientCapabilities"]
```

Under `extensions` there, Ahmed looks for `"io.modelcontextprotocol/tasks": {}`. A `tools/call` request that can't become a task leaves that extension out, so his server checks each request. It should answer with a task only when the extension is present. Otherwise the call fails with the tool error `Unsupported result type 'task' for tools/call`.